**Pulling call metrics and call details from the Zoom Phone Dashboard**

Past call metrics on the Zoom Phone Dashboard have no scope of their own: "List past call metrics" shares `phone:read:list_call_logs:admin` or `phone:read:list_call_logs:master` with "List call logs". Looking up details of a call through "Get call details from call log" uses another granular OAuth scope, `phone:read:call_log:admin` or `phone:read:call_log:master`. These assignments come from the granular scopes reference kept by the partner-built Zoom plugin in anthropics/knowledge-work-plugins.